If claude-opus-5-6 wraps up an agentic loop sooner than its token allowance should require, one possible cause is a client that resends the whole history and also lowers the carried-over budget on each request. The model is then told it has fewer tokens than it really does. Choosing a generous budget and leaving the pacing to Claude works better than copying the countdown in client code. The field involved is `task_budget.remaining`, part of the Claude API's beta task budgets feature.